If a message to Claude goes over the maximum input length allowed, it must be cut down before sending. Claude signals this with the text "Your message will exceed the length limit for this chat. Try attaching fewer or smaller files or starting a new conversation." This is called a length limit error, and its wording suggests the fixes: fewer attachments, smaller attachments, or a fresh conversation.